One piece of resume logic can serve both a Claude turn cut off at its output limit and a turn that ran out of server time. Under the beta Resumable Messages feature, `max_tokens` and `server_timeout` stops are resumed the same way, provided a resumption token came back. When no token came back for either of them or for `pause_turn`, the response says so with the type `unavailable`. A C# or Go program finds it on `Resumption` within `StopDetails`, a Java or PHP program looks in `stopDetails`, and the API's own names are `resumption` within `stop_details`.